**`client.beta.messages.create` with skills**

`client.beta.messages.create` is the Anthropic Python SDK method that the Claude Cookbook custom skills tutorial (October 15, 2025) calls to use skills in a message. Besides `model`, `max_tokens` and `messages`, the request names its skills in `container`, includes the code execution tool in `tools`, and lists three beta identifiers in `betas`.

```python
response = client.beta.messages.create(
    model="claude-sonnet-5-5",
    max_tokens=4096,
    container={"skills": [{"type": "custom", "skill_id": skill_id, "version": "latest"}]},
    tools=[{"type": "code_execution_20250825", "name": "code_execution"}],
    messages=[{"role": "user", "content": test_prompt}],
    betas=[
        "code-execution-2025-08-25",
        "files-api-2025-04-14",
        "skills-2025-10-02",
    ],
)
```